**Q: Could you walk me through what `main()` does in the Zoom plugin's Windows Video SDK sample, including what settings it reads?**

In that example from Anthropic's knowledge-work-plugins repository, `main()` begins with `CoInitialize(NULL)`, because COM is required for some SDK features. It then loads `config.json`, reading `jwt`, `session_name`, `password` and `user_name`. When absent, `password` defaults to an empty string and `user_name` defaults to "Bot". Next it initializes the Zoom Video SDK, joins the session and runs the Windows message loop until exit. It finishes with its cleanup routine followed by `CoUninitialize()`. A failure in loading, initializing or joining makes it return 1.

```json
{
  "jwt": "eyJhbGciOiJIUzI1NiIsInR5cCI6IkpXVCJ9...",
  "session_name": "my-session",
  "password": "",
  "user_name": "Bot"
}
```